Can a request to Claude's Messages API link to an MCP server that is hosted remotely? Anthropic made that direct connection available on May 22, 2025. The capability applied to remote MCP servers and was in beta when it was released. Its name on the Claude Platform is the MCP connector.